Years ago, a telecom team let their signaling server accept one message earlier than the written protocol allows, because some partner equipment sends it that way. Nothing in the code explains why. A developer who inherited the server now worries an audit will mislabel it.

The Early Reachability Audit in the Claude Security plugin for Claude Code, stage 2 of its attack-surface-analysis skill, handles this case by asking. It tells Claude to pause and ask the user when the implemented ordering diverges from the written definition in a way that looks deliberate and the intent classification hinges on evidence the code does not show. The audit notes that compatibility with non-conforming peers is common. Intent classification labels each path intended-early, unintended-early or unknown, and the audit separates those cases with recorded evidence, never by assumption. The developer can then supply the history the code lacks.